The Code w/ Claude 2026 Tokyo agenda that listed the "Tool, skill, or subagent?" workshop had three kinds of sessions: Founder stage sessions, Builder stage sessions and workshop sessions. Alongside them, demos and office hours ran all day. The two worked differently: attendees could drop by for a demo between sessions, but office hours required signing up in advance.